Each branch of a gym chain has its own Claude Enterprise organization and its own timeline page in an internal portal. Head office reads every branch's security controls daily, yet those reads never appear on any timeline. The portal selects records whose organization field equals the branch's ID.

Head office uses a key for the parent organization, which can name any linked organization in the Compliance API Security posture endpoint, `GET /v1/compliance/organizations/{organization_id}/security_posture`. For that kind of key, the recorded `compliance_api_accessed` activity has `organization_uuid` set to `null`, so the filter discards it. The activity's `url` is the field that names the organization read.

The portal should place these activities on a timeline by the organization named in `url`. An entry there shows a request that passed the key, scope, and version checks without a query parameter. It may still have failed, because both outcomes are recorded.